**Q: My validation scripts pass on the command file. When I finally try the command by hand, what am I supposed to be looking for?**

The testing guide in the command-development skill, part of the plugin-dev plugin in Anthropic's claude-plugins-official repository, calls this step Level 3, manual command invocation. It names three things to confirm about a Claude Code slash command. First, the command appears in the list shown by `/help`. Second, it executes without errors. Third, its output is what you expected. This level follows Level 1 (syntax and structure) and Level 2 (frontmatter fields), which examine the file rather than run it.